A payroll-reporting agent logs in to a vendor by trading a client secret for a session token through an OAuth client-credentials grant. The developer stored the secret in a vault so the agent would never see it, then noticed the returned token in plain view inside the sandbox.

Claude Managed Agents (beta) substitutes `environment_variable` credentials in one direction only. The sandbox's placeholder becomes the real secret on outbound requests, but a token that comes back from the exchange arrives unredacted.

For exchange-based flows, the developer performs the exchange in his own code and stores the resulting token in the vault. In Python, with that token in `session_token`:

```python
client.beta.vaults.credentials.create(
    vault_id=vault.id,
    display_name="Vendor session token",
    auth={
        "type": "environment_variable",
        "secret_name": "VENDOR_TOKEN",
        "secret_value": session_token,
        "networking": {"type": "limited", "allowed_hosts": ["api.example.com"]},
        "injection_location": {"header": True},
    },
)
```